**I expected a Claude cost search to open with comparing models. Why does the procedure have a "Step 0" about caching?**

In an eval-driven cost-reduction search, Step 0 is caching health, and it comes first because the accuracy of every later cost measurement depends on it. Caching is configuration. You don't search over it the way you search over model or effort; you get it working and keep it working. Its main way of failing is silent invalidation, so a model comparison run on a broken cache produces misleading costs without warning.

Step 0 also recurs. After each lever change, including every model or effort decision, you verify cache health again rather than relying on the check you did at setup.